The anthropics/skills marketplace in Claude Code supports installation through a menu. Once the marketplace has been added with `/plugin marketplace add anthropics/skills`, the user makes four selections in order:

1. `Browse and install plugins`
2. `anthropic-agent-skills`
3. `document-skills` or `example-skills`
4. `Install now`

The third selection decides which set of skills gets installed.